**Q: What do failures look like if async tools end up in an on-demand compaction request or a batch? I need to write the error handling.**

The two cases fail differently on the Claude API. For compaction on demand, a Messages request that sets the `compaction` parameter returns a 400 error when `messages` contains a running result (reporting an async call still in progress) or a late result (one delivered later in the conversation). Waiting for the work to finish doesn't help, because the 400 error persists even after every call has ended.

Batch processing reports the problem in the request's result. A batched request that has the wait tool, which Claude calls to wait on async calls, or that has `status`, ends with an `errored` result. Neither feature is available with async tools.